**Chatty question, sorry! My agent uses async tools for long builds, and I'm thinking of moving its conversations onto message threads. Does anything change about data retention?**

Yes, it changes. Async tools on the Messages API, where a slow call gets a `status: "running"` result first and its outcome later, are eligible for zero data retention (ZDR), with restrictions for Covered Models. Without a message thread, they add no storage of their own. A message thread isn't ZDR eligible, though. Once the conversation is on a thread, the thread's own retention covers the whole conversation, including calls that are still running, such as a build that hasn't returned yet. The ZDR eligibility of async tools doesn't carry over to a conversation on a thread.